A quality engineer at a machining shop asks Claude to map fields from the plant's maintenance system, and she wonders why the whole mapping appears in the chat when a spreadsheet would be tidier. The behaviour comes from the custom-connector skill in Anthropic's Claude for Manufacturing plugin, a reference implementation in the anthropics/claude-plugins-official repository. The skill tells Claude to print every document it produces in full in the reply, because the person reads the reply, and "a document only on disk has been neither seen nor checked." Claude may also save a copy as Word or Excel, never as `.txt`, but a file can't replace the reply. One document is handled differently: the connection plan is saved and named in the reply, and it is printed in full only when no file can be written.